How many roles come back at once? A data engineer at a large retailer asks this while building a nightly export of her Claude organization's roles. She wants as few requests as possible and had planned to ask for 5000 rows per call.

The List Compliance Roles endpoint of the Claude Compliance API, `GET /v1/compliance/organizations/{org_uuid}/roles`, controls this with the optional `limit` query parameter, which sets the maximum number of results. Left out, it defaults to 500. The minimum is 1 and the maximum is 1000, so 5000 is out of range and 1000 is her largest choice:

```bash
curl "https://api.anthropic.com/v1/compliance/organizations/$ORG_UUID/roles?limit=1000" \
    -H 'anthropic-version: 2026-10-21' \
    -H "Authorization: Bearer $ANTHROPIC_COMPLIANCE_API_KEY"
```

When more roles exist than one response holds, `has_more` is `true`, and the `next_page` token goes into the `page` parameter of her next request.